Grace runs the build systems for a news app. Her repository merges through a queue and receives regular automated dependency updates, and she needs to know how a new security job treats both.

The sample pull request workflow of the Claude Security plugin for Claude Code has an `if` condition that is to be kept:

```yaml
if: >-
  github.event_name != 'merge_group'
  && (github.actor != 'dependabot[bot]'
  || github.event.pull_request.head.repo.full_name != github.repository)
```

It skips merge queue (`merge_group`) runs, and it skips Dependabot's runs on branches of the repository itself. Skipped runs count as passing, so a pass there means no scan took place.

Scanning in a merge queue is not supported. Because her repository has one, Grace uncomments the `merge_group:` trigger under `on:`. The job is then skipped in the queue, which counts as passing.